Luis runs operations for a twelve-person design agency. His staff want Claude in the browser at their desks, on their phones between client meetings, and in a desktop app, while the two web developers want it in their terminals. He has begun a spreadsheet of separate subscriptions to price each of these.

One subscription covers all of them. A Claude Team or Enterprise plan gives access to Claude on the web, desktop and mobile apps, plus Claude Code, the command line tool that brings Claude models into the terminal.

On the Team plan, every seat includes Claude Code. New and self-serve Enterprise plans include it with the single Enterprise seat. The exception is older Enterprise plans, where Claude Code requires a Chat + Claude Code seat or a Premium seat.